Keeping control and offloading implementation to Anthropic pull in opposite directions when a team builds with Claude. The team might write and run everything itself, accept a ready-made agent loop (the repeating cycle that drives an agent's work) inside a process it operates, or let Anthropic host the loop, tool execution, and runtime. Those three options are, in order, the Messages API, the Claude Agent SDK, and Claude Managed Agents.